**`AgentCustomToolUse` with permission `Allow` (Managed Agents, Rust)**

`AgentCustomToolUse` is the stream event for a call to a custom tool, one that your own code executes, in a Claude Managed Agents session (beta). When its `evaluated_permission` is `Allow`, the Rust client runs the tool immediately with `call.name` and `call.input`, a `serde_json::Value`. The output string goes back through `BetaManagedAgentsEventParams::user_custom_tool_result`. You write `run_custom_tool`, and `send` is a closure around `events.send`.

```rust
use anthropic::types::beta::sessions::events::{
    BetaManagedAgentsAgentEvaluatedPermission as Permission,
    BetaManagedAgentsEventParams as UserEvent,
    BetaManagedAgentsStreamSessionEvents as Event,
};

match event {
    Event::AgentCustomToolUse(call) if call.evaluated_permission == Some(Permission::Allow) => {
        let output: String = run_custom_tool(&call.name, &call.input);
        send(UserEvent::user_custom_tool_result(&call.id, output)).await?;
    }
    _ => {}
}
```